**Q: My Managed Agents agent wrote `unit_plan.md` during a session. Can I get the finished text out of the event history?**

Yes, provided the agent saved it with whole-file `write` calls. Each such call appears in the Claude Managed Agents event log as an `agent.tool_use` event named `write` that holds the full content, so the last one for that path is the final version. In Python, with the beta header:

```python
unit_plan = ""
for ev in client.beta.sessions.events.list(
    session.id, limit=1000, betas=["managed-agents-2026-04-01"]
):
    if (
        ev.type == "agent.tool_use"
        and ev.name == "write"
        and ev.input.get("file_path", "").endswith("unit_plan.md")
    ):
        unit_plan = ev.input["content"]  # keep the last write
```

This approach doesn't hold if the agent patches files with the `edit` tool. In that case, read the file itself instead of replaying writes.